Sandbox-restriction errors are the 400 and 403 responses that the Claude API returns for certain calls made with a valid key from a `limited` cloud sandbox in Claude Managed Agents (beta). The Claude API itself produces them. For that reason, extending the environment's `allowed_hosts` list has no effect on them. The same setting is spelled `allowedHosts` in Java and PHP and `AllowedHosts` in C# and Go, and it is equally ineffective there. The remedy is to make the call from outside the sandbox.